**Q: CMEK already attached, zero `anthropic_access` events in our feed. Does that prove nobody at Anthropic has viewed anything?**

Don't draw that conclusion yet. If your organization already has a customer-managed encryption key (CMEK) attached, Access Transparency might not be on. Access Transparency is the feature that writes an `anthropic_access` activity to the Compliance API Activity Feed when Anthropic personnel view your covered content, and it writes those activities only when it's enabled. An empty result could therefore mean that the feature isn't active.

Attaching a key can turn on Access Transparency, but an existing key is no guarantee that it did. To check the status, contact your Anthropic account representative.